A Claude Enterprise organization that wants to see how its token consumption changes over a span of dates can get that history as a series of time buckets, by minute, by hour or by day. Those buckets can hold one total each, or they can be split by dimensions such as product and model through the `group_by[]` parameter, which accepts more than one dimension. The Claude API endpoint that does this is Get Token Usage Over Time, `GET /v1/organizations/analytics/usage_report`, which is marked legacy.